**Say my agent wanders off task, or gets prompt-injected in production. What contains it under openshell-policy?**

The threat model of openshell-policy in anthropics/claude-quickstarts treats these as two cases. An agent that makes a mistake or wanders is held by its starting policy, which is close to what the task uses, and by the ceiling, the most access its kind of agent may ever have. An agent that follows injected instructions during the Run phase, when proposals for new rules are turned off, is held by its starting policy, and it cannot widen that policy. The second answer depends on proposals being off; in the Discover phase, with proposals on, only the ceiling holds an injected agent.